# How to Start Using the Productboard Connector with Claude

These steps follow what the Claude marketplace listing for the Productboard connector says the connector needs and does. Productboard is the product management platform that holds a team's feedback, plans and specs.

**Step 1. Have MCP access switched on.** This comes before everything else. A Productboard workspace admin needs to turn on MCP access, so a user who is not an admin has to ask one.

**Step 2. Add the connector.** The marketplace page carries an "Add to Claude" link, which opens in a new tab.

**Step 3. Know the boundary.** What Claude can see matches what you can see in Productboard, and nothing more. If you cannot see an item yourself, Claude cannot see it either.

**Step 4. Send in feedback.** Share a customer email or your notes from a call. According to the listing, Claude logs that material as feedback, which keeps Productboard current.

**Step 5. Ask a question.** Phrase it in plain language. The listing says that Claude's answer comes from your own product data in Productboard.

**Step 6. Hand off repeating work.** For jobs that come around again and again, pair the connector with a scheduled agent, meaning an agent that runs on a schedule. The listing says Claude then takes on recurring product ops, and it gives two examples: creating status updates and flagging stale features.